Priya, a build engineer browsing the anthropics/oncall-kit repository on GitHub, finds an incident thread about a broken docs build and wonders whether it records a real outage. It does not. The file `test-fixtures/corpus/threads/INC-2047.md` carries the heading "INC-2047 — 2026-06-27 (FICTIONAL — test fixture)", so the people and events in it are made up.

In the thread, Sam Wu writes at 08:45 that the docs build is red on main, adds "no alert fired that I can see", and tags @ci-oncall, the continuous-integration on-call. Kai Chen responds and notes that the problem "didn't match our usual patterns." Kai then posts the root cause ("docs build broken by markdown lint version"), the fix ("pinned linter"), and, at +22m, a resolution saying that metrics are back to baseline. The last message is a note for next time: "dev report".